The `name` frontmatter value of a Claude Code subagent should be unique across subfolders. If two files under the same `.claude/agents/` directory declare the same name, Claude Code loads only one of them. The `/doctor` command, a setup checkup, helps catch this: it reports files in the same directory that share a name and proposes renaming or removing all but one.